Step 4, Competitive Intelligence, of the company research workflow in Anthropic's initiating-coverage skill (repository anthropics/financial-services) identifies 5-10 competitors. They span direct competitors with the same products or markets, indirect competitors offering substitute solutions, and emerging competitors, meaning disruptors. The step also checks the company's 10-K filing for its own list of competitors. Each competitor is researched through its website and, if it is public, its SEC filings, noting key products, positioning and differentiators, with market share estimated if data is available.